**Transient server rate-limit errors (429s) in Claude Code**

Transient server rate-limit errors are 429 responses that are unrelated to the user's own usage limit. Claude Code 2.1.199, released July 2, 2026, began retrying them automatically with backoff instead of failing the turn. The change applied to subscribers, and it covered only those 429s that did not stem from the user's usage limit.